**After kicking off a Claude Managed Agents session from TypeScript, how do I get its identifier and see what state it's in? First project, so the whole call would help.**

Await `client.beta.sessions.create` and read `id` and `status` from the result. A minimal call has three fields:

```typescript
const session = await client.beta.sessions.create({
  agent: { type: "agent", id: agent.id, version: agent.version },
  environment_id: environment.id,
  async_tools: { type: "enabled" },
});
console.log(session.id, session.status);
```

In this snippet, `agent` is the object returned earlier by `client.beta.agents.create`, which supplies both the ID and the version, and `environment` comes from `client.beta.environments.create`. The third field is `async_tools: { type: "enabled" }`. The agent has to exist before this call, and the same stored agent ID serves every later session.